One team at a used-car marketplace owns three agents: a quick tagger for listings, a 650-listing fraud audit, and a buyer help chat. Someone proposes adding a second reviewing agent to all three.

The answer differs for each. In a Claude Managed Agents (beta) workflow run, where an agent spreads a job over many agents, a second-look review adds about one more agent per item. The tagger is meant to be cheap and fast, so the review is left out. The audit warrants it, but 650 listings with a reader and a reviewer each could go over the run's limit of 1,000, so the system prompt should have each agent take several listings. The help chat answers one question at a time, and this review applies only to the items of a run. It gets no extra checkers; its system prompt can tell it to check its own work before replying.